A developer on an online ticketing product has just finished a BigQuery sales analysis with Claude and wants to save the approach for reuse. He starts composing a long system prompt to teach Claude the file layout for packaged instructions.

That prompt is unnecessary. The reusable package is an Agent Skill, and Claude models handle the Skill format and structure natively. Neither a special system prompt nor a "writing skills" skill is required. He asks the instance he was working with:

```text
Create a Skill that captures this BigQuery analysis pattern we just used. Include the table schemas, naming conventions, and the rule about filtering test accounts.
```

Claude generates properly structured content for `SKILL.md`, the Skill's main file, with appropriate frontmatter and body. His next step is reviewing the draft for unnecessary explanations.